**My Claude Agent SDK agent writes lovely account briefings in the terminal, but now my manager wants them on our dashboard and in Salesforce. Do I have to write a parser for the text?**

No, structured outputs exists for this situation. Prose works well for a person reading a terminal, but it is hard to pipe into a downstream system. With structured outputs in the Claude Agent SDK, you define a schema for the briefing, and the model returns JSON validated against it rather than free text. In Python you parse that output with `json.loads()` and feed the result straight into Salesforce, a dashboard, an alert system or any other consumer that expects structured data.